Two developers on a property-management platform disagree about their agent's tool lookup. Ines prefers word matching because their tool names are descriptive. Callum prefers meaning-based matching because tenants phrase requests in unexpected ways.

They do not have to pick a winner. Their lookup is the `search_tools` meta-tool of Model Context Protocol (MCP) progressive discovery, which lets a model find tools on demand, and it can use a hybrid strategy that combines approaches. One way is to score across both rankings: the keyword ranking (BM25 or regex matching) and the embedding ranking (vector similarity over tool descriptions) each contribute to the result. Another way is to choose a different strategy depending on the use case or the query. Ines and Callum might, for instance, send queries that closely echo tool names to keyword search and loosely worded ones to embeddings.